**Can I give the regex tool search tool my own name, like `find_tools`, when I declare it for the Claude Messages API?**

No, the name is fixed. The regex tool search tool takes the `name` `tool_search_tool_regex`, which is how the model calls it and how it shows up in `tool_use` blocks. For `type`, you may write either the dated form, `tool_search_tool_regex_20251119`, or the undated `tool_search_tool_regex`. The optional fields on this entry in the `tools` array of `POST /v1/messages` are `allowed_callers`, `cache_control`, `defer_loading` and `strict`. A minimal declaration needs only the type and the name:

```json
{
  "type": "tool_search_tool_regex_20251119",
  "name": "tool_search_tool_regex"
}
```